**I wrote a function that removes all "setup" fields after turn one of a message thread: system, tools, MCP servers, container. Reasonable?**

Half of that list is right. In a message thread (the beta Messages API feature that keeps a conversation on the server), `system` and `tools` do belong only in the create request, and repeating them on a continue request is a 400.

`mcp_servers` and `container` work the other way. The API doesn't store MCP server URLs, MCP tokens or the container `id`, so both fields go on every request that uses them. Keep them consistent too: `mcp_servers` (apart from each server's authorization token) and the `skills` in `container` are fixed for the thread, and a change returns a 400 `thread_fingerprint_mismatch`.